How many tokens is the subtitle-timing agent consuming? A developer at a documentary studio can see that each tool call finished and how long it took, yet no usage numbers are on screen.

By default, the terminal view of `ant beta:sessions connect` (`ant` CLI 1.32.0 or later) shows a Claude Managed Agents session's messages and tool calls, with each call's duration and outcome. A status bar reports whether the session is running, idle, or waiting for approval. Token usage belongs to the detail layer, together with tool inputs and results and status events. Pressing Ctrl+O shows that detail, and pressing it again hides it.

When she knows in advance that she wants the detail, she starts with it visible by adding `--verbose` or its short form `-v`:

```bash
ant beta:sessions connect sesn_011CZkZAtmR3yMPDzynEDxu7 -v
```